**Code review: `values.yaml` for an MCP tunnel deployment**

The change under review configures the Anthropic Helm chart, version 2.1.0, for MCP tunnels on Claude Platform (research preview), using programmatic access through Workload Identity Federation. The team already created a tunnel in the Claude Console, in a non-default workspace, and wants to use it.

```yaml
api:
  wif:
    federationRuleId: "fdrl_..."
    organizationId: "00000000-0000-0000-0000-000000000000"

tunnel:
  id: ""
  tokenVersion: "1"

gateway:
  config:
    routes:
      docs: http://docs-mcp.internal:8080
      search: http://search-mcp.internal:8080
```

**`api.wif`:** Both keys are the right ones. Replace the placeholders with the federation rule's real `fdrl_...` ID and the organization's UUID.

**Missing `workspaceId` (blocking):** The tunnel is outside the organization's default workspace, so add `workspaceId: "wrkspc_..."` under `api.wif`. Confirm too that the rule's service account has been made a member of that workspace, because membership is what the Tunnels API checks when authorizing.

**`tunnel.id` (blocking):** An empty string tells the setup hook to create a tunnel at install time. To attach to the one from the Console, put its `tnl_...` ID here.

**`tunnel.tokenVersion`:** Fine at `"1"`. Future editors should know that raising this number causes the next upgrade to rotate the tunnel token.

**`gateway.config.routes`:** The shape is correct, with one name-to-address entry for each upstream MCP server. Claude will reach these two at `docs.<your-tunnel-domain>` and `search.<your-tunnel-domain>`. Please verify that both servers are running and that the cluster can reach each address.